# Reading a domain entry the way the validator does

In Claude Managed Agents, the `web_search` and `web_fetch` tools of `agent_toolset_20260401` each take either an `allowed_domains` list or a `blocked_domains` list. The table annotates sample entries. A rejected entry produces a 400 `invalid_request_error` on agent create or update, and on session create or update when the request supplies `tools`.

| Entry | Verdict | Reason |
|---|---|---|
| `Example.com/` | accepted | Case is not significant, and one trailing `/` is ignored. |
| `https://example.com` | rejected | An entry has no scheme. |
| `example.com:443` | rejected | An entry has no port. |
| `*.example.com` | rejected | Wildcards are not accepted. |
| `bücher.example.com` | rejected | Non-ASCII names must be written in `xn--` Punycode. |
| `203.0.113.7` | rejected | IP addresses are refused in any form. |
| `intranet` | rejected | Single-label names are refused. |
| `co.uk`, `com` | rejected | Bare TLDs and registry suffixes are refused. |
| `localhost`, `printer.local` | rejected | `localhost` is refused, as are hosts ending in `.localhost`, `.local`, `.internal`, `.localdomain` or `.invalid`. |
| `example.com/blog` | depends on the tool | `web_search` accepts a path suffix, and `web_fetch` does not. |

The wildcard is unnecessary, because an entry matches the named domain and every subdomain below it. Writing `example.com` therefore takes in `docs.example.com` and `www.example.com`; the `www.` prefix gets no special treatment. Coverage runs downward only, so `docs.example.com` matches neither its parent `example.com` nor its sibling `api.example.com`.

The last row comes with restrictions. A path on a `web_search` entry must be free of spaces and of the characters `?`, `#`, `$`, `,`, `|`, `^` and `!`. The search provider treats such an entry as a URL pattern, and a plain hostname is the preferred form.